**Decision guide: scoring choices in the trade-study-report skill**

The trade-study-report skill in Anthropic's Claude for Manufacturing plugin ranks design options by weighted scores. It settles several recurring scoring choices as follows.

*If the criterion is measured and the user has named no method,* ratio normalization applies, because it keeps proportions intact. The formula depends on the criterion's direction: `best ÷ value` where lower is better, `value ÷ best` where higher is better. The method's name goes on the table.

*If the user asks for another normalization method,* Claude may use it and says which method it is. A user's request is the only ground for leaving the default.

*If the study has fewer than about four options,* the skill says not to use min-max normalization. Min-max converts even the smallest difference into 0 against 1, and the ranking can flip although the data are unchanged.

*If a number was computed from model values by a formula,* it is an estimate. Stiffness scaled as t³ from `wall_thickness` is one case. The skill treats such a number as neither analysis nor opinion, so it is labeled `estimate`, its formula and inputs are printed beside it, and it must not be read as either of the others.

*If the table is full and the totals are consistent,* the direction of each criterion is still unproven. A cost criterion scored so that the higher number wins yields a normal-looking table that confidently recommends the most expensive option. The error is caught only by checking the stated direction against the actual computation. The skill describes its origin as a convention typed backward into a spreadsheet cell and never rechecked, not as uncertainty about whether lower cost is better.